The secretary of a bowling league keeps a season of scores in one dataset and wants the league's app to hand back a chart of team averages for the noticeboard.

This in-and-out pattern suits the Files API paired with the code execution tool. The app uploads the scores and gets a `file_id`, the unique identifier of the stored file. A Messages request passes that ID in a `container_upload` content block, the block type that sends a file to the code execution tool. The chart that the tool creates is then downloaded through the Files API. Documents can serve as inputs in the same way as datasets.

Downloads cover only the generated side. The chart is available, but the uploaded scores are marked `downloadable: false`, so the app keeps its own copy. Model support for such file types with the code execution tool should be checked in that tool's documentation.